**List Telemetry Destination Workspaces (Claude API, beta)**

List Telemetry Destination Workspaces is a beta organization endpoint of the Claude API. It reads the workspace list that belongs to one telemetry destination and returns the workspaces on it, with the newest entry first. The destination is named by its `tdst_...` ID in the path, and the method is GET.

```
GET /v1/organizations/telemetry_destinations/{destination_id}/workspaces
```

Anthropic's OpenTelemetry export guide explains more about choosing the workspaces of a destination.